Adding a folder in step 2 of the import wizard in Claude Desktop on third-party (3P) imports only three things from it: sessions, their output files, and project names. If the folder is just the application-data directory copied from another device, that device's Code sessions aren't imported. To move Code sessions, attached files, memory, project files, and other data from another device, the user should export their data on that device instead.